**Q: Could I wipe the old setup-created CA on our Claude Enterprise MCP tunnel tonight and run setup tomorrow morning?**

Don't split it that way. Deleting the stored certificate authority (CA) can't be undone, and nothing can renew the server certificate until setup passes, so run setup immediately after the deletion. Have the setup token, the recorded old fingerprint and room for a new CA in place first.

On Helm, the deletion is:

```bash
kubectl -n mcp-tunnel patch secret mcp-tunnel \
  -p '{"data":{"ca.crt":null,"ca.key":null,"ca-pending.crt":null,"ca-pending.key":null}}'
```

On Docker Compose, from the deployment directory on the first host:

```bash
sudo rm data/ca.crt data/ca.key
```

These commands are only for installs where you supplied no certificate at deployment.